External-key validation has no endpoint of its own on Claude Platform on AWS. An external key here is a customer-managed encryption key (CMEK), and the Admin API's other external-key endpoints do work on AWS. The check happens at the moment the key is attached to a workspace. Administrators who prefer not to call the API can register a key and attach it in the Claude Console.